If context consumption is a concern in a Claude application that searches many contracts, traditional retrieval-augmented generation (RAG), the usual way of searching documents with an LLM, is not the only design available. An advanced RAG variant needs less context than traditional methods and ranks documents for retrieval more efficiently, working from brief summaries that Claude writes for each document. Its name is summary indexed documents.